**Seeding Claude Fable 5's notes from old sessions**

*I've got plenty of past sessions with the agent but an empty notes folder. Must I write the first lessons by hand?*

No, Claude Fable 5 can bootstrap its memory system (the place where it stores lessons for later runs) by reviewing that history itself. Try this prompt, replacing `[X]` with your notes location:

```text
Reflect on the previous sessions we've had together. Use subagents to identify core themes and lessons, and store them in [X]. Make sure you know to reference [X] for future use.
```

The prompt asks for four things: look back over earlier sessions, delegate the extraction of themes and lessons to subagents, save the results in the location you named, and consult that location in later work.